A game studio's infrastructure lead treats a quiet alerts channel as good news: no message from Anthropic, no problem. She wants to know whether that assumption holds.

It doesn't for organization webhooks, the Claude API beta that sends events about your organization to an endpoint you register. Anthropic gives no notice when it drops an event, disables an endpoint, or skips an event because the endpoint is disabled. Silence can mean that a message was lost.

She should add a catch-up job that runs at a regular interval, such as once a day, and also:

* When event types are first added to an endpoint
* After the endpoint has an outage
* After the endpoint is turned back on

Each run begins by confirming that the endpoint's `state` is `enabled`. It then checks the resources behind whichever event groups the studio uses: user profiles, encryption keys, or customer-owned storage.